A head of market risk at a multi-asset fund is tired of tools that start from zero every morning. Yesterday's explanation of a move in rates exposure is forgotten by today, and her analysts rebuild the story each time. She asks what other risk teams are doing about it.

Anthropic's guide "The AI investment firm" addresses this in its chapter on middle-office risk management. According to the guide, risk teams are building agents that keep context from one day to the next. The typical agent it describes works alongside the risk managers, uses the firm's own data, and helps them explain each day's changes in risk across asset classes. The carried-over context speaks directly to her complaint, since such an agent does not begin each day without the previous day's picture.